**I deny a directory with `denyRead` in the `sandbox` option, then re-allow one subfolder with `allowRead` in my inline `settings`. It used to work, and now the exception is ignored. What happened?**

Claude Agent SDK for TypeScript 0.3.345 changed how those two places interact. An `allowRead` entry in inline `settings` no longer applies when it falls inside the `denyRead` of the `sandbox` option. Your subfolder sits inside the denied directory, so the entry in inline `settings` has no effect.

The fix is to move it: list the subfolder in the `sandbox` option's own `allowRead`, so that the denial and its exception are both written in the `sandbox` option.